**Q: In the beta Agents API of the Claude API, I'd guess that changing an agent is a PUT or PATCH and retiring one is a DELETE. Correct?**

No, both of those operations use `POST`. You update an agent by sending a `POST` to its own path, and you archive it by sending a `POST` to that path with `/archive` appended. Retrieving a single agent is a `GET` on the same path that the update uses:

```
GET /v1/agents/{agent_id}
POST /v1/agents/{agent_id}
POST /v1/agents/{agent_id}/archive
```

In order, these are the operations that Anthropic's reference calls Get Agent, Update Agent and Archive Agent. In each path, `{agent_id}` stands for the ID of the agent you want to act on.